**Dense charts, Claude Sonnet 5.5, tight budget. Cheapest way to get better readings?**

Add image tools before you touch effort, the setting that controls how much the model thinks. Let Claude Sonnet 5.5 crop, zoom, or run code on the image. For dense charts this improves accuracy at every effort level, and it does more than raising effort does.

The tested comparison: with tools at `high` effort, the model read charts more accurately than it did without tools at `max` effort, and the cost was a fraction as much. One caveat if you also handle technical drawings: on those, the tools help only at `high` effort and above.